**How many apps have people actually made on Anything?**

More than 800,000 in five months, according to Anthropic's customer case study on the startup. That count covers the five months leading up to the case study and refers to apps built by users of Anything's agent, which runs on Claude and the Claude Agent SDK. Many of those builders had never written code. The figure should not be confused with the platform's user count, which the same case study put at 1.5 million.